A general counsel reading an automated deadline report notices that some dates carry warnings and others do not, and he asks whether his attorneys may skip the unmarked ones. The report comes from the `docket-watcher` managed agent in Anthropic's anthropics/claude-for-legal repository, where every deadline carries a `confidence` field and a `needs_verification` field. The report segregates low-confidence entries, and it stamps a verification callout on anything not derived from an unambiguous federal rule. The README says to treat that as the minimum, not the ceiling, of human review, so the unmarked dates cannot be skipped. Judges override defaults by individual order, local rules change, and the date the clerk actually docketed service may differ from the date the docket displays. His docketing attorney confirms each recommended deadline against the controlling rule and books the date.